Listing company names tells an acquirer nothing about a deal, according to the S&P Global tear-sheet skill in the anthropics/financial-services repository. What the skill wants instead is an explanation of what each overlap or complement implies for an acquisition. It sorts that reasoning under three headings, one on shared customers (Customer Overlap), one on products and technology (Technology / Product Complement) and one on rivals (Competitive Displacement). Together they make up Strategic Fit Analysis in the Corporate Development tear sheet, a profile of a potential acquisition target.